A chess-coaching site inherited a settings panel with a slider labelled "reasoning allowance". The slider fed a hand-picked number into `budget_tokens` on an earlier Claude model. The new maintainer is moving the site to Claude Opus 5.5 and is unsure what the slider should map to.

Two different mechanisms are involved. Extended thinking is the manual mode on earlier Claude models, where the developer supplies `budget_tokens`. Adaptive thinking lets the model itself decide how much to think, steered by the effort parameter.

Claude Opus 5.5 uses adaptive thinking, always on. The panel's purpose, letting coaches influence how deeply the model reasons about a position, is served on this model by effort, whose default on the Claude API is `medium`. The maintainer replaces the token-count slider with an effort setting.